Layered configuration is the Claude for Government feature that sets defaults for sub-agencies. As Anthropic described it on July 7, 2026, the defaults include what Claude can connect to, which features are available, and instructions that guide how Claude interacts with users. It is one of the administrative capabilities Anthropic says match how departments are organized.